**Q: Does Island only track sessions where a person is typing to Claude? I'm more curious about the autonomous ones.**

Island covers both. Its Claude Compliance API integration gives security and compliance teams visibility into every Claude session, whether user-driven or autonomous. It covers conversation topics and tool, model, and skill usage, along with continuously enriched detection of sensitive-data exposure and policy violations for posture assessment and anomaly detection.

The Compliance API is how security platforms access Claude data, and it is available to Claude Enterprise plans and Claude Platform customers. Conversation content and session content from Cowork and Claude Code come through it for Claude Enterprise, whereas prompts and model responses aren't available for Claude Platform. On Claude Enterprise, only the Primary Owner can enable the API.